**Model Scaffolding (M) criteria**

Model Scaffolding, the M bucket in the rubrics of Anthropic's k12-teacher-skills repository, evaluates the conversational behavior of the model that generates the materials, not the content of the artifact. Its criteria check whether the model asks for missing information before generating, whether it proactively produces student-facing materials without re-prompting, and whether it offers meaningful follow-up options at the close of Turn 1.